Which Claude Platform tool runs both Python scripts and Bash commands? A developer might ask this when a job for the Claude API mixes shell work, such as counting the lines in a file, with Python work, such as computing averages from that file's contents. One tool handles the pair of languages, and it executes them in a sandboxed container, meaning an isolated space for running code. That tool is the code execution tool.